**Got a complete sample schema for pulling lead details from a sales email with Claude's JSON outputs?**

This one goes in the `schema` key of `output_config.format`, next to `type: "json_schema"`, in a Claude API request. It defines three strings and one boolean, names all four in `required`, and sets `additionalProperties` to `false`.

```json
{
  "type": "object",
  "properties": {
    "name": {"type": "string"},
    "email": {"type": "string"},
    "plan_interest": {"type": "string"},
    "demo_requested": {"type": "boolean"}
  },
  "required": ["name", "email", "plan_interest", "demo_requested"],
  "additionalProperties": false
}
```

Send `claude-opus-5-6` an email in which John Smith (john@example.com) shows interest in the Enterprise plan and asks for a demo next Tuesday at 2pm. The response's text content block then holds JSON like this:

```json
{"name": "John Smith", "email": "john@example.com", "plan_interest": "Enterprise", "demo_requested": true}
```